The policy-diff skill in Anthropic's claude-for-legal repository gives Claude a short sequence for comparing a regulation with an organization's policies. Claude first loads the policy library index, which records policies, their locations and their owners, from this file:

```
~/.claude/plugins/config/claude-for-legal/regulatory-legal/CLAUDE.md
```

It then extracts the requirements from the regulation and matches them to the indexed policies. The output is a gap analysis, requirement by requirement, that says which policy needs updating.